**MCP App entry point and Community listings**

An MCP App's entry point can appear in Claude while a developer tests the MCP server as a custom connector, that is, a connector added by URL. The same entry point stays hidden for people who install a Community listing of that connector from the Connectors directory. Seeing it during testing therefore doesn't show that users of a Community listing will see it.